# How to get through a first session with Claude Code

Claude Code, Anthropic's AI coding agent, needs no configuration before first use. These steps take a developer from nothing to a first real task.

**1. Open Claude Code.** There are two routes. Sign in to Claude Desktop and open the Code tab, or install the command-line interface (CLI) and start it in any repository:

```
curl -fsSL https://claude.ai/install.sh | bash
cd <your-repo>
claude
```

**2. Run `/init` once.** After that single command, setup is finished.

**3. Get oriented.** If the code is unfamiliar, ask for a tour with the prompt that the Claude Code communications kit suggests for understanding code: "walk me through how [module] works, then tell me where the entry point is." Replace `[module]` with a real name such as the auth module. Claude Code reads what it is given access to, and file reads inside the working directory go ahead without a permission prompt.

**4. Pick a tedious bug.** A good first task is a bug you have been putting off because it is tedious. A flaky test fits well: "the test in [file] is flaky — figure out why." With a real file, that becomes "the test in `auth_test.go` is flaky — figure out why."

**5. Answer the permission prompts.** Claude Code asks for approval before it edits a file, runs a shell command, or touches anything outside the working directory. Expect a prompt when it wants to run the test or change the code, even though its earlier reading of the repository raised none.